Elicitation and confirmation widgets are the two confirmation routes that Anthropic's `build-mcpb` security reference suggests for local MCP servers that ship write or delete tools. The reference says to consider requiring explicit confirmation through one of them, so that the user approves each destructive call. For elicitation it points to `../build-mcp-server/references/elicitation.md`. For a confirmation widget it points to the `build-mcp-app` skill, which adds interactive UI widgets such as confirm dialogs rendered inline in chat.